**Q: `web_fetch` config on `anthropic_beta_bedrock_agent`: same two fields as `read`, right?**

No, it has six. The `read` config exposes only `enabled` and `permission_policy`, but `tools.agent_toolset_20260401.configs.web_fetch` in the Anthropic Terraform provider's `anthropic_beta_bedrock_agent` data source (a Managed Agents agent on Amazon Bedrock) adds four more. The complete list, all read-only:

- `allowed_domains` (List of String)
- `blocked_domains` (List of String)
- `enabled` (Boolean)
- `max_content_tokens` (Number)
- `permission_policy` (Attributes), the permission policy for tool execution
- `url_sources` (Attributes), which sources contribute URLs the tool may fetch

The additions beyond the `read` pair are the two domain lists, `max_content_tokens` and `url_sources`. The provider itself is in public beta.